Before lunch, Hana downloaded a 40 MiB PDF from her SSH session in Claude Desktop. After lunch, with the app still open, a similar file was refused. In between, her IT team had placed Claude Code's managed settings on her laptop.

Her device has no value for `remoteFileDownloads`, the key that chooses which files users can download from an SSH host or a Code session in WSL. With the key unset, an open Claude Desktop app goes from `all` to `limited` at the next download after a profile, a policy, or Claude Code's managed settings appear on the device. Under `limited`, PDFs stop at 25 MiB.

The change back is slower. If IT removes every sign of an administrator from the device, the app keeps `limited` until its next launch, so Hana would have to quit and reopen Claude Desktop.